**Q: The exact same close-out sentence shows up on several machines from different manufacturers, including the one that's down. More matches means stronger evidence for the Claude for Manufacturing diagnosis, doesn't it?**

No, the skill reads that pattern the opposite way. The breakdown-diagnosis skill in Anthropic's Claude for Manufacturing plugin runs a template check that groups close-out notes by exact text. Identical text on assets of different makes counts as a template: a default the technician clicked, not an observation about this machine.

The note is still shown, with the label "same text on N assets — not specific to this machine", and it may be mentioned as a fleet-wide pattern. It is never cited as this machine's evidence for any candidate cause.